# Decision guide: Workspace settings you cannot undo

Three values in a Claude API Create Workspace request (`POST /v1/organizations/workspaces`) are permanent once they take effect. Settle each one before sending the request.

**Where will the data be stored?** `data_residency.workspace_geo` fixes the geographic region for the Workspace's data storage and is immutable after creation. The choice is narrow: `"us"` is both the only value and the default.

**Should your own key encrypt the Workspace's data?** If so, pass `external_key_id`, the ID of a customer-managed encryption key (CMEK) configuration. You create that configuration with the External Keys API, and your organization must have CMEK enabled before the field can be set. Data stored for the Workspace is then encrypted with the referenced key. The field is write-once, so an attached key can be neither detached nor swapped for another. Rotation remains possible: you rotate the underlying key on your cloud KMS, and the Workspace keeps the same `external_key_id`.

**Should all inference belong to one user profile?** If so, pass `user_profile_id`. From then on, every inference request through the Workspace has to name that profile. The API rejects a request that names no profile, and it rejects one that names a different profile. You cannot remove the profile from the Workspace or replace it afterward. The attachment also constrains the profile itself, which can't be deleted until every Workspace that has it is archived.

Both `external_key_id` and `user_profile_id` are optional, so leave them out when the answer to either question is no.